**Briefing: keeping held money visible in the ap-processor skill**

The ap-processor skill belongs to Anthropic's Small Business plugin, in the GitHub repository anthropics/knowledge-work-plugins. Its "Payment Run" reference file deals with proposing which vendor bills to pay and with the approval gate ahead of any payment. Several of its instructions concern money that is not going out, and how the owner hears about it.

**Trimmed runs.** An owner may have stated a floor for the account balance. When a proposed run would drop the balance under that floor, Claude is told to say so before requesting approval and to offer a trimmed version. A smaller run must come with an account of what was held back, so that the owner knows a vendor is waiting.

**Disputed balances.** When the owner pays only part of a bill, the disputed balance is to remain visible in aging, the listing of unpaid bills by age. The file's concern is a balance that sits unnoticed until it becomes a collections call.

**What a full proposal shows.** The file's made-up example, a Thursday run for an owner called Ray, lists the bill count and total (11 bills, USD 22,140), two past-due bills, and a discount expressed in dollars (USD 124). It names three held bills with their reasons: two quantity variances and one unreadable total. It also gives the balance after the run, USD 31,400, against a payroll of USD 18,900 on the 15th. Approval is requested in a single question that states the amount out, the balance left and the upcoming payroll.